**Incident review: the pre-flight token count that started failing**

*Background.* In this example, a chat backend on the Claude API uses Claude Haiku 5.5 with `thinking.block_binding.prefix_mismatch_behavior` set to "error". The model has preserved thinking, which binds every `thinking` block to the `system` prompt, `tools` and messages that preceded it. Before each `/v1/messages` call, the backend sends the same conversation to `/v1/messages/count_tokens`.

*What happened.* Long conversations began failing with a 400 in the counting step, and the Messages call was never made. The error said that the block "is bound to a different conversation" and that content was missing starting at `messages.2`.

*First wrong turn.* The team suspected the counting code. The count endpoint was in fact running the conversation check that `/v1/messages` runs, so a harness that counts first meets the mismatch there. Under "drop_block" the endpoint would have returned 200 with the stale block excluded from the count.

*Finding the edit.* No API signal names a line of application code. That holds for the 400 text, for `input_transformations` and for the `anthropic-thinking-prefix-mismatch` header, which is unpublished and may change or stop without notice. The team narrowed the search in three steps:

1. The header was present, and its `pattern` and `changed_validated` fields pointed to a place in the request.
2. A diff of consecutive requests with `prefix_diff.py` showed that early messages had disappeared.
3. A scan of the code found the truncation routine that removed them.

*Follow-up.* The backend now records its own digest for each request: hashes of the canonical `system`, the name-keyed `tools` and the `messages` up to each replayed thinking block. The request whose digest changed can be found even when the header is absent.